**Lookups run freely, refunds wait for a person**

Mei runs support tooling at a bike rental company. Her agent, built on the Claude Agent SDK in TypeScript, has two functions of her own: one looks up a booking and one issues a refund. Lookups should happen without interruption, but she wants someone to say yes before money moves.

Permission configuration in the Agent SDK controls which tools run automatically and which require approval. To pre-approve the lookup, she adds it to the allowed tools, here for a server named `rentals` built with `createSdkMcpServer()`:

```typescript
options: {
  mcpServers: { rentals: rentalsServer },
  allowedTools: ["mcp__rentals__lookup_booking"]
}
```

For the refund tool, the TypeScript SDK lets her add a `permission_policy` for that tool to the config object that `createSdkMcpServer()` returns, which can require approval for Claude's calls or block them. In Python, pre-approved tools go in `allowed_tools` on `ClaudeAgentOptions`.